**Q: New to MCP here. How do I control the tools that come from one MCP server without listing settings for each tool by hand?**

Use an MCP toolset. In the Claude beta Messages API, `BetaMCPToolset` (`type: "mcp_toolset"`) is a single configuration object covering a group of tools from one MCP server. You point it at the server with the required `mcp_server_name` string, which must be between 1 and 255 characters long.

```json
{"type": "mcp_toolset", "mcp_server_name": "tickets"}
```

From there, the toolset lets you set whether tools are enabled and their `defer_loading` value across every tool the server provides. When a few tools need different treatment, you can add optional per-tool overrides through `configs`, while `default_config` holds the settings shared by all of them.